Dev runs long agent sessions from a PHP research tool and polices their spending with a cron script that stops anything running too long. He also copies Skills out of his team's GitHub repository by hand.

One release of the Anthropic PHP SDK speaks to both chores. Version 0.41.0, dated 2026-08-06, added support for session budgets and for skills auto-loading from GitHub. It also added support for the advisor tool and for pinned inference location. Upgrading to 0.41.0 or later gives his code all four.

The advisor tool appears twice in the SDK's history. Version 0.13.0 (2026-04-09) first added it as a beta advisor tool, and 0.41.0 listed it again among these additions. An older install that already has the beta advisor tool can still lack session budgets and GitHub auto-loading.